**Invited people suddenly can't open a Claude artifact**

If people who accepted an invitation are locked out of a Claude artifact on a Team or Enterprise plan, an owner may have switched off email invitations, a beta feature. Their accepted invitations still exist, and access returns when the setting is on again. The 30-day clock on pending invitations keeps running from the send date. Colleagues invited at a company-verified domain are unaffected as long as they're signed in to another organization under the same parent organization and "Email invitations within your parent organization," available on Enterprise plans, is enabled.